A volunteer building a public library's catalog helper has started writing code to catch refusals, pull a token out of the response and resend the request to a backup model. The logic has no branches: every refusal gets the same treatment.

That code is unnecessary. The token belongs to fallback credit, a Messages API beta (`fallback-credit-2026-07-01`) that bills a retry on another model as if the conversation had been there from the start. Claude Platform also offers server-side fallback and client-side fallback, and each of them applies that credit on the developer's behalf. For a retry without custom logic, either one is the better choice.

Redeeming the token by hand makes sense when the application writes its own retry. In that case the retry that carries `fallback_credit_token` can't also set `fallbacks`.